**Selection round or confirm runs: which number is the headline?**

Use the confirm's number. In an eval-driven cost search for a Claude API app, the selection round is where candidate model and effort configurations are compared and a winner is picked. The pre-registered confirm then reruns that winner fresh. A selection result can be a favorable draw, so it should not lead the report. In a measured frontier-hard migration, the single cheapest selection pass showed -48% against the old-model baseline, while the fresh-run means showed -43%. Quality moved as well: the configuration drew 11 of 20 at selection, then 11, 6 and 11 in the three confirm runs, failing the confirm's stability clause.